**The machine I'm setting up has no GitHub SSH key. Can Claude Code fetch plugins from GitHub some other way?**

Yes, over HTTPS. Claude Code 2.1.141 (May 13, 2026) added the `CLAUDE_CODE_PLUGIN_PREFER_HTTPS` environment variable, which clones GitHub plugin sources over HTTPS instead of SSH. It was meant for environments like yours that lack a GitHub SSH key. One version detail matters if you also manage plugin marketplaces: adding and updating a marketplace began respecting `CLAUDE_CODE_PLUGIN_PREFER_HTTPS` in 2.1.144, released May 19, 2026. For both plugin sources and marketplace add or update to use it, run 2.1.144 or later.